A scheduled job for a vineyard-tour booking assistant runs under an IAM role, and the company reaches Claude through Claude Platform on AWS. The developer wants the job to collect the cases that Anthropic sends for review, and wonders whether to add an Anthropic key to its environment.

The job's AWS credentials do the authenticating. The feature is the Safety Cases API, in beta on Claude Platform on AWS and part of the Compliance API, which must be turned on first. The calling IAM principal, here the job's role, has to be allowed two groups of actions:

- the IAM actions for Safety Cases
- the two AWS STS actions that every caller needs

The Safety Case actions cover every workspace, so the company should limit which principals get them. To test the role, the job lists Safety Cases, and a 200 response confirms access even when the list is empty.